After a long day, a site reliability engineer snaps at someone who criticized his change to the Grafana plugin in anthropics/claude-tag-plugins. By morning he regrets it and wants to know what the project expects from him.

The repository's Code of Conduct gives five examples of behavior that contributes to a positive environment. They are demonstrating empathy and kindness toward other people; being respectful of differing opinions, viewpoints and experiences; giving and gracefully accepting constructive feedback; accepting responsibility and apologizing to those affected by one's mistakes, and learning from the experience; and focusing on what is best for the overall community, not just for individuals. Applied to his case, that means owning the remark, apologizing to the reviewer it affected, taking the criticism gracefully, and weighing the change by what serves the whole community.